### Exit code 0 and status line scripts

Exit code 0 is the condition Claude Code waits for before it displays anything from a status line script, the shell script whose printed text fills the custom bar at the bottom of the interface. If the script ends with a non-zero code, the status line goes blank. A script that produces no output has the same effect. This minimal Bash script meets both requirements by printing text and exiting successfully:

```bash
#!/usr/bin/env bash
input=$(cat)
echo "status ok"
exit 0
```